Whenever his two search methods disagree, Kwame picks whichever list looks better that day and ignores the other. He builds a research assistant for an agricultural co-op, and passages that placed well in both lists sometimes never reach the top.

Reciprocal Rank Fusion (RRF), used in the hybrid search pipeline of Claude Academy's "Claude with Amazon Bedrock" course, removes that choice. RRF builds one unified ranking by considering how well each document ranks across all the search systems, such as vector search and BM25 keyword search. It doesn't rely on any single system's scoring method. Each text chunk receives an RRF score, and a higher score means a more relevant chunk. To produce the final ranking, Kwame sorts the chunks by RRF score from highest to lowest, so a passage's standing in every list counts toward its position.